**`console.debug` logging in the MCP Apps SDK**

`console.debug` is what the MCP Apps SDK (`@modelcontextprotocol/ext-apps`) uses to log the protocol messages that pass between an MCP App view and Claude. A view is a rendered instance of the app's UI. These logs appear in developer tools and help with troubleshooting app tools, the tools that a view registers for Claude to call. In Chrome, the messages show up at the **Verbose** log level.